**Which values can I read back from an RBAC group in the Anthropic Terraform provider?**

The `anthropic_rbac_group` resource exposes five read-only attributes, which you can read but not set in your configuration:

- `id` (String) is the ID of the RBAC Group.
- `created_at` (String) is an RFC 3339 timestamp of when the group was created.
- `updated_at` (String) is an RFC 3339 timestamp of when the group was last updated.
- `role_ids` (List of String) holds the RBAC Role IDs attached to the group.
- `source_type` (String) records how the group was created.

The two arguments you can set yourself are separate from these: the required `name` and the optional `deletion_protection`.